Linux and WSL2 machines need `bubblewrap` and `socat` for Claude Code's Bash sandbox. A sandbox that can't start does not stop the session by default: commands simply run without isolation, even when `sandbox.enabled` is `true`. To make Claude Code exit with an error at startup when the platform or dependency check fails, also set `sandbox.failIfUnavailable` to `true`. Anthropic-hosted environments are an exception, where Claude Code can start anyway and leave commands unsandboxed.